**Restricting which GitHub accounts can link to an organization**

Team and Enterprise Owners who want to control which GitHub organizations and personal accounts may be linked to their organization have a setting for that purpose. Because it starts switched off, the limit applies only once it is turned on. The setting is called Git providers, and Anthropic added it to Claude Code on the web in release 2.1.334.